Priya runs operations at a design agency. Her team wants an assistant they can talk to in Slack, and she wants to ask questions in claude.ai about decisions buried in old Slack threads. She assumed one setup would cover both needs.

Those are two separate ways of using Claude with Slack, and they point in opposite directions. Claude Tag brings Claude into the Slack workspace itself, and an admin sets it up once for the whole team. The Slack connector lets Claude in claude.ai reach into Slack, searching the workspace's channels, direct messages, and files for context.

Priya's team needs Claude Tag. Her own research in claude.ai needs the Slack connector. Both are available on Team and Enterprise plans, and the connector requires the Claude app in Slack to be installed first.